Timing decides which `ant` CLI command to use for the events of a Claude Managed Agents session. If the agent has already replied and you want to read the messages, `ant beta:sessions:events list` fits. If the session is in progress and you want every event on stdout the moment it comes in, choose `ant beta:sessions:events stream` with JSONL output:

```bash
ant beta:sessions:events stream \
  --session-id session_01JZCh78XvmxJjiXVy3oSi7K \
  --format jsonl
```